**Manifest checks in the MCP Skills extension**

A manifest in the MCP Skills extension (`io.modelcontextprotocol/skills`) is the set of file URIs, sizes and digests in a skill's entry. For a skill that has one, the host MUST do three things. It restricts file reads to URIs in the manifest it retained when loading the skill. It verifies each file's raw byte size and SHA-256 digest before use. It also parses the frontmatter of `SKILL.md` and compares it field-by-field with the entry's `frontmatter`.